**Cases for my Claude coding assistant's eval contain code blocks of their own. How long should the outer markdown fence be?**

It must be longer than any run of backticks in that case's text. A line of backticks inside a case can close the fence early, so no fixed length is safe for every input. Work out the length per case when you generate the review file, as in this Python helper:

```python
import re

def fence_for(text):
    longest = max((len(run) for run in re.findall(r"`+", text)), default=0)
    return "`" * max(3, longest + 1)
```

A case containing three backticks in a row gets a four-backtick fence, and one containing four gets five.